Hana maintains Terraform for two client projects at a consultancy. Each has a live Claude workspace that needs a setting available only on the beta workspace type, and neither workspace can be torn down. One project runs a recent Terraform release and the other is pinned to a version older than 1.7.

The Anthropic Terraform provider (public beta) gives a procedure for moving a workspace from `anthropic_workspace` to `anthropic_beta_workspace`. On the newer project, Hana adds a `removed` block for the old address containing `lifecycle { destroy = false }`, and an `import` block for the new address.

On the project running Terraform before 1.7, she uses commands instead: she runs `terraform state rm` on the old address and `terraform import` on the new one. Either way, the existing workspace ends up under `anthropic_beta_workspace`; editing only the type name would not move it.